**Implementation checklist: the application side of Claude's text editor tool**

Because the text editor tool (`str_replace_based_edit_tool`) is client-side, every file read and every edit happens in code that you write. Claude asks for an operation with a `tool_use` content block, and you answer with a `tool_result` content block. The items below follow a Messages API conversation with a supported model such as `claude-opus-5-6`.

**When Claude needs to look at something**

- [ ] Expect a `tool_use` block carrying the `view` command once Claude has the tool and a prompt that may call for examining or modifying files. Claude decides what it needs to see, which can be a file's contents or a directory's listing.
- [ ] Pull the file or directory path out of the request.
- [ ] Read the file, or list the directory.
- [ ] Cut the file contents to the `max_characters` length if your tool configuration set that parameter. This truncation is your application's job. The parameter works only with `text_editor_20250728` and later versions.
- [ ] Continue the conversation with a new `user` message that holds the output in a `tool_result` block.

**When Claude wants a change**

- [ ] Be ready for `str_replace`, which supplies the old text and its replacement.
- [ ] Be ready for `insert`, which adds text at a specific line number.
- [ ] For `str_replace`, take the file path, the old text and the new text from the request, then perform the replacement in the file.
- [ ] Report the result of the edit back to Claude.

**At the end**

- [ ] Collect Claude's closing message, a complete explanation of what it found and which changes it made.